A newly hired event coordinator has inherited a team memory that the company's AI tools share, and she wants to know where to begin: what basic actions the assistant can take on that memory and what habits it is meant to follow.

In the Dazzer plugin from the Claude plugin marketplace, the skill to look at is using-dazzer. Skills are how the plugin supplies Dazzer's rules for using the memory, and the listing calls this one "the entrance to a Dazzer memory." It sets out the verbs that read, save, correct, confirm, forget and track the work. It also covers two practices: checking before answering, and saving what settles with its source. For her venue bookings, that means the skill covers checking the memory before a question about a booking is answered, and saving a settled choice together with where it came from.